An attacker picks which authentication mechanism to engage, or engages none at all, so a code path is exposed whenever some execution gets to it before any mechanism has succeeded. The Claude Security plugin's Early Reachability Audit calls such a path pre-authentication, a category spanning all code that can execute between accepting input and establishing identity, the authentication routines included. The line that ends this zone is the first credential check, key verification or session validation to succeed under the program's own model, and the audit names it the authentication boundary.